A backend developer defining a database table for a game studio's Claude Code history makes the "which model" column mandatory. The first import rejects many rows.

The data comes from the Compliance API's local session messages endpoint, which gives Claude Enterprise organizations transcripts of sessions run on users' machines. Each message has a `role` of `user` or `assistant`, a `content` array of `text`, `tool_use` and `tool_result` blocks, and a `model`. On an assistant turn captured from the Claude API, `model` names the model that served it, for example `claude-opus-5-6`.

The column must accept nulls. `model` is `null` on user messages. It is also `null` on any assistant message whose `provenance` field, which describes how content was captured, is set: client-asserted history and synthetic markers were not produced by a model, and the serving model is unknown for unavailable content.